Multimodal output from a tool to Claude is sent as content blocks, of which three types are allowed: text, image, and document. The simpler option is returning a string, which ends up as a single text content block. Whether a tool returns a string or blocks is determined by the tool signature of the Anthropic SDK in use. These rules describe tools executed by the SDK tool runner, a beta feature that automates the agentic loop.